# Decision Guide: Archived Memory Stores in Terraform

The `anthropic_beta_memory_stores` data source in the Anthropic Terraform provider lists memory stores, and its documentation sets out what archiving one means. The questions below cover whether to archive a store and whether to list archived ones.

**Might the store be needed by a new session?** Archiving can't be undone, and an archived store can't be attached to new sessions. A store that future sessions will use should stay unarchived.

**Will anything still be written to it?** Once a store is archived, its memories can't be created or updated, and the store itself can't be updated either.

**Is only reading or cleanup left?** An archived store still allows four things: reading its memories, deleting its memories, redacting their versions, and deleting the store.

**Should archived stores appear in a listing?** By default they do not, because `include_archived` is a Boolean that defaults to `false`. That default suits a configuration looking for stores to attach. For an inventory that also covers archived stores, set it to `true`:

```hcl
data "anthropic_beta_memory_stores" "inventory" {
  include_archived = true
}

output "archived_ids" {
  value = [
    for s in data.anthropic_beta_memory_stores.inventory.items : s.id
    if s.archived_at != null
  ]
}
```

**How are the two kinds told apart?** The `archived_at` field holds the time of archiving in RFC 3339, or `null` if the store hasn't been archived, which is the test the output above applies. The neighboring `created_at` field, also in RFC 3339, records when the store was created.